# How to set the starting permission mode in Claude Code on a cloud provider

A permission mode decides which actions Claude Code takes without asking. In auto mode, a classifier model reviews actions instead of you. These steps apply to Amazon Bedrock, Google Cloud's Agent Platform, Microsoft Foundry, and signed-in Claude apps gateway sessions, where auto mode is available by default.

**1. Match the model to a Claude Code version.** Auto mode on these providers works with Claude Opus 4.6 or later, Sonnet 4.6 or later, Haiku 5.5, and the Fable models. Three models have a version floor:

| Model | Minimum Claude Code version |
| :- | :- |
| Opus 4.6 | v2.1.328 |
| Sonnet 4.6 | v2.1.328 |
| Haiku 5.5 | v2.1.293 |

Update Claude Code if an interactive session on one of these models opens in Manual mode on an earlier version.

**2. Choose another mode for interactive work, if you want one.** For terminal and VS Code sessions, set `permissions.defaultMode`, or pick a mode from the VS Code extension's mode indicator.

```json
{
  "permissions": {
    "defaultMode": "acceptEdits"
  }
}
```

**3. Request auto mode for scripted runs.** Give `claude -p` the flag `--permission-mode auto`. An Agent SDK run takes `permissionMode: "auto"` in TypeScript or `permission_mode="auto"` in Python.

```bash
claude -p "Fix the failing tests" --permission-mode auto
```

**4. Know where the review happens.** From v2.1.278, Claude Code on Bedrock, Agent Platform, Foundry, or Claude Platform on AWS asks the server to review actions by default, on any plan. The same holds whenever `ANTHROPIC_BASE_URL` points at an LLM gateway or proxy. A signed-in Claude apps gateway session needs v2.1.280 or later for that server-side review.